**Getting a Claude Code skill's hooks back in a locked organization**

When your organization's `strictPluginOnlyCustomization` managed setting restricts Claude Code hooks to plugins and managed settings, a skill that isn't exempt runs without its frontmatter hooks. To restore them, change how the skill is delivered. One kind of skill that retains its hooks under the lock is a skill inside a plugin. The steps are to place the skill in a plugin, add that plugin to a marketplace listing, then install from the marketplace. An `is blocked by enterprise policy` refusal means the administrator has to allow that marketplace first.